To produce a weekly neighborhood newsletter, an editor assistant delegates to a fact-gatherer and a layout helper. The C# developer fixed the editor to US processing and is about to list the two helpers, neither of which has a region set.

That mix isn't allowed in Claude Managed Agents (beta). In an agent's `multiagent` configuration, which lets it hand work to other agents, `subagents` and `workflows` each have a `predefined_agents` list. The agent and every agent in those lists must all pin the same inference geo, or all have no pin.

She has two ways forward: give both helpers the same `"us"` value for `inference_geo` in their `model` objects, or clear the editor's pin so that all three are unpinned. In C# and Go the list is `PredefinedAgents`, and in Java and PHP it is `predefinedAgents`.